An accountant asks Lars, who runs a small surveying firm, how much of last month's expenses lack a receipt. Lars would like Claude to find out, but he is wary of anything being altered in his expense system along the way.

In the month-end-prep skill of Anthropic's Small Business plugin, Expensify is read-only search. It reports expenses, reports, receipts and approval states, and it changes nothing.

The accountant's question is answered by the has-receipt filter, which surfaces what the skill calls the substantiation gap: expenses with no receipt attached. The result becomes a line in the close packet, the month-end document forwarded to accountants and lenders. The skill's sample wording is "USD 2,140 across 17 expenses with no receipt attached", which it describes as a close-packet line an accountant will actually use.